**CSS to get Zoom Client View on top of a React layout?**

The zoom-meeting-sdk-web-client-view skill, from the partner-built Zoom plugin in Anthropic's knowledge-work-plugins repository, gives this rule for React/Next single-page apps in which the Zoom Meeting SDK Web Client View renders behind the app layout:

```css
#zmmtg-root {
  position: fixed !important;
  inset: 0 !important;
  z-index: 9999 !important;
}
```

The selector targets `#zmmtg-root`, the main meeting container that the SDK adds automatically, so you style it without creating it yourself. The rule's purpose is to make the container occupy the viewport and sit above other fixed elements. All three declarations carry `!important`, and the `z-index` value is 9999.